Nobody can say that a computed miniprotein design binds its target until a binding assay has been run. Passing the computational screens and the later checks by hand only makes a design a candidate for expression and that assay, and the choice of what reaches the bench rests with a qualified protein scientist. This is the position of Anthropic's Binder Gauntlet guide, which documents the `binder-gauntlet` skill in the `anthropics/life-sciences` repository.